Monthly permits at a parking garage are issued by the garage's own code when the agent asks for one. Ordinary permits work, but reserved-bay permits, which need a manager's yes, come back with a 400 error when the client reports the outcome.

The agent runs in a Claude Managed Agents (beta) session with async tools, so its calls stay open while it does other things. A request for the garage's tool arrives as `agent.custom_tool_use`. If the call is allowed, the client starts the tool, keeps reading the stream, and sends `user.custom_tool_result` when the tool completes.

Reserved-bay calls arrive with `evaluated_permission` set to `ask`. The client had been issuing those permits at once and sending the result first. The correct sequence is to review the call, send `user.tool_confirmation`, and send the result only after that confirmation.